Three trusted certificates show in the admin page, but the script written by a car-rental firm's developer found only one. Her script looked at running containers and skipped a stopped copy and a second deployment on the same cluster.

When listing the certificate authorities (CAs) in use by a Claude Enterprise MCP tunnel, which connects Claude to MCP servers in a private network, every install counts. That includes stopped installs and any that share a cluster or host.

She prints each install's CA fingerprint separately. On Helm, that means using the install's own name and cluster context. On Docker Compose, it means using the install's own deployment directory. A host added to an existing setup uses its first host's CA, so she should expect no extra fingerprint from it. The complete list is what she compares with **Certificates** on the tunnel's page.